`download_id` is an identifier your application assigns to a file download in the Claude API's browser use tool (`browser_toolset_20260801`). It correlates entries about the same file across results. Those entries go in `state_changes`, the side-effect list of the `browser_state` block. Downloads run asynchronously and can span several results, so three event types exist: `download_started`, `download_completed` and `download_failed`.

```json
{
  "type": "download_started",
  "download_id": "dl-1",
  "url": "https://example.com/pricing/price-list.csv"
}
```